After weeks of automated prompt tuning, a grant-proposal drafting service built on Claude scores better than ever on its eval, and its finance lead asks why each finished draft now costs more. Nobody asked for higher spend, but nobody told the tuning loop about spend either.

This kind of loop is a hillclimb: it proposes a change, measures it on the eval, and keeps what improves the objective. An optimizer pursues exactly what is registered as that objective. When only quality is registered, cost is free to drift upward. In one measured search, a quality-only climb raised cost per deliverable by 75%; a team's own figure has to be measured on its own eval.

The fix is to register cost in the objective before restarting. For lower cost subject to quality, that objective is three adoption gates: a quality band, a cost margin and a predicted mechanism.